A mentoring app at a civil-engineering firm shows a senior engineer the Claude budgets of her two trainees. The developer's URL helper joins the two IDs with a comma, and he wants to check the expected format before shipping.

The Spend Limits API for Claude Enterprise organizations uses bracket notation for list parameters: the parameter name followed by `[]` is repeated once for each value. Two user IDs are written like this:

```text
user_ids[]=user_01AbCdEfGh&user_ids[]=user_01JkLmNoPq
```

A third trainee would add a third `user_ids[]=` pair. The other list filters, `period[]`, `status[]` and `actor_ids[]`, follow the same pattern, so the helper should emit one name-and-value pair per item. If the list of IDs changes while paging through results, the app must start again from the first page, because an old cursor sent with changed filters returns a 400.